**Quick reference: where the IDs go in memory store calls**

Memory stores give Claude Managed Agents persistent text files ("memories") across sessions, and each change to a memory is kept as an immutable version. The feature is in public beta. Memory store requests use the `agent-memory-2026-07-22` beta header, which SDKs send automatically, and combining it with `managed-agents-2026-04-01` yields a 400.

**Python SDK**, under `client.beta.memory_stores`:

| Call | First positional argument | How the store is given |
| --- | --- | --- |
| `memory_versions.list` | store ID | positionally |
| `memory_versions.retrieve` | version ID | `memory_store_id=` |
| `memory_versions.redact` | version ID | `memory_store_id=` |
| `memories.delete` | memory ID | `memory_store_id=` |

Looking up an earlier state of a memory uses both conventions back to back:

```python
for v in client.beta.memory_stores.memory_versions.list(store.id, memory_id=mem.id):
    print(v.id, v.operation)

version = client.beta.memory_stores.memory_versions.retrieve(
    version_id, memory_store_id=store.id
)
print(version.content)
```

Redaction scrubs a historical version that holds a leaked secret, PII or data under a user-deletion request, and it follows the second convention:

```python
client.beta.memory_stores.memory_versions.redact(version_id, memory_store_id=store.id)
```

**Raw HTTP** puts the IDs in the path, beneath the root `/v1/memory_stores`. The routes include:

```
POST   /v1/memory_stores
POST   /v1/memory_stores/{memory_store_id}/archive
GET    /v1/memory_stores/{memory_store_id}/memories
POST   /v1/memory_stores/{memory_store_id}/memories/{memory_id}
GET    /v1/memory_stores/{memory_store_id}/memory_versions
POST   /v1/memory_stores/{memory_store_id}/memory_versions/{version_id}/redact
```

The archive route deserves care, since a store cannot be unarchived.

**Command line** users reach the same feature through `ant beta:memory-stores ...`.